At 502 tools, one triage configuration cost $1.02 a run and another cost $0.56, a 45% gap, while both scored within 15 to 18 correct out of 20 issues. Anthropic measured this on Claude Sonnet 5 with prompt caching on in August 2026, padding the agent's two tools with unused definitions from public MCP servers. The costly setup loaded every definition and had cost $0.55 at 7 tools. The cheaper one never left the $0.55 to $0.56 range, because the added tools were marked `defer_loading` behind tool search.